Before the network team will touch the proxy, they want evidence. Henrik, a site reliability engineer, believes that it swallows the opening message of every coding session.

He operates a Claude Code self-hosted environment (public beta, Team and Enterprise plans), and the log of the runner, the process serving the session, can confirm the cause. These steps apply to runners on Claude Code v2.1.287 or later at the default `--log-level info`; older runners log the lines later or not at all.

1. Wait for `--startup-timeout-min` to pass, 15 minutes by default. The runner stops the session and logs a line that contains `no child output for` and ends `— releasing`.
2. Search for `SDKStartup: SSE`. These lines follow a `finished: interrupted` line, a few lines after the first one.

Most of them have no timestamp, so Henrik's log collector may show them elsewhere.